**Naming libraries in a prompt for sandboxed code**

A prompt that asks Claude to use a particular package only works when that package is already in the sandbox, since the offline container cannot fetch or install anything while running. Asking for symbolic math points to sympy or mpmath. Charts call for matplotlib or seaborn. Tables and models rely on pandas, numpy, scipy, scikit-learn and statsmodels, while dates, time zones and other chores are covered by python-dateutil, pytz, tqdm and joblib. All of these ship pre-installed with the Claude API code execution tool.